Primary and key secondary endpoints each need null and alternative hypotheses that are formal and testable. Alongside them, a protocol names the kind of comparison being made (such as superiority, equivalence or non-inferiority, or dose response) and the period over which each endpoint will be analyzed. In the NIH/FDA clinical trial protocol template that accompanies the clinical-trial-protocol skill in Anthropic's anthropics/healthcare repository, these statements go in Section 9.1, "Statistical Hypotheses".